**Weekly update, annotated: did the tool-result fix work?**

An engineer on a code-search agent running on Opus 5.5 sent this draft update. Opus 5.5 has preserved thinking, the Claude API check that ties each `thinking` block to the conversation recorded in its `signature`. The figures are illustrative.

> "We shipped three changes together. Requests failing the check fell from 900 to 300. Calling it fixed."

**Note 1: the number is the wrong unit.** One edit to an early turn makes every later thinking block stale, and each subsequent request that replays a stale block fails again. A single long conversation broken near its start can contribute dozens of those 900 failures, so request counts inflate the damage. Report instead how many conversations broke and at which turn each one broke. Preserved thinking is measured in conversations that keep their reasoning.

**Note 2: three changes hide which one helped.** The `/claude-api preserved-thinking-migration` workflow fixes edits singly. It uses the Claude API's own response to prove that an edit causes a break, and uses the API's response again to prove the fix.

**Note 3: there is a loop for this.** The project already has an eval, so the fixes can go through the `hillclimb` subcommand with the drop count as the metric. Each round makes one change, measures it, and then keeps or reverts it.

The revised update read:

> "Round 1 stopped trimming old tool results. Broken conversations went from 40 of 100 to 12 of 100, and the remaining breaks start at later turns. Kept. Round 2 is next."